**`InternalError` in MCP 2026-07-28**

`InternalError` is a JSON-RPC error in the Model Context Protocol (MCP), version 2026-07-28, with the code `-32603`. It indicates that an internal error occurred on the receiver, and it is returned when the receiver encounters an unexpected condition that prevents it from fulfilling the request.

```json
{
  "code": -32603,
  "message": "Internal error"
}
```